**"helpers/zoom_video_sdk_*.h: No such file"**

"helpers/zoom_video_sdk_*.h: No such file" is a header include error that the Zoom plugin's build-errors guide lists for Zoom Video SDK for Linux builds. The Zoom plugin is a partner-built Claude plugin in Anthropic's knowledge-work-plugins repository. Its solution is to include both paths in CMake, where the second one serves the `helpers/` relative includes:

```cmake
include_directories(
    ${CMAKE_SOURCE_DIR}/include
    ${CMAKE_SOURCE_DIR}/include/zoom_video_sdk  # For helpers/ relative includes
)
```